Two code paths exist in a warehouse-inventory assistant: one sends normal requests and another handles retries after a refusal. A JSON diff of the logged bodies shows nothing, but the Claude API rejects the retry's token, saying that the request body does not match the original refused request.

The token belongs to fallback credit (beta, `fallback-credit-2026-07-01`), which credits cached input when a refused request is retried on a fallback model. The match involves betas as well as the body. A beta present on only one of the two requests can fail the match with the same message as a body difference, so both requests must send the same betas.

The developer logs both `anthropic-beta` headers and compares them. The other thing to check is whether the retry code removed thinking blocks. Key order and whitespace don't matter.